# Design note: auto mode traffic that a Claude Code gateway must tolerate

Auto mode in Claude Code checks actions with a classifier. An LLM gateway that proxies Claude Code can see two kinds of related traffic.

**Server-side classifier review.** This review adds an `anthropic-beta` header value and a `safeguards` request field. Setting `CLAUDE_CODE_DISABLE_EXPERIMENTAL_BETAS=1`, which stops pre-release capabilities, doesn't guarantee that they vanish. Both remain in sessions where the review stays on, for example when `/status` shows **Auto mode server** as `Enabled`. When a host platform embedding Claude Code sets `CLAUDE_CODE_PROVIDER_MANAGED_BY_HOST`, the variable also doesn't stop auto mode sessions from requesting the review on Amazon Bedrock, Google Cloud's Agent Platform, Microsoft Foundry or a Claude apps gateway.

A strict allowlist built on that variable would fail for other reasons too. Claude Code still sends the beta values for extended context, interleaved thinking and effort, `output_config.effort`, the adaptive reasoning `thinking` field, `role: "system"` mid-conversation entries, the OAuth beta value for subscription authentication, and developers' own additions through `ANTHROPIC_BETAS` or `CLAUDE_CODE_EXTRA_BODY`.

**Claude Code's own classifier requests.** When the server-side checks don't reach a session, some of these requests have `"fallback_check":1` in the JSON string in `metadata.user_id`. The gateway should let them through, since some rejections make Claude Code deny the action being checked.

**The retirement error.** The API may have stopped accepting these requests from an organization. In that case it returns status `400` with `auto_mode_gateway_check_retired` in `error.details.error_code`. A gateway that rewrites errors has to preserve the `400` status and retain that string, either in `error.details.error_code` or in the error message.